**Cleaning up and preventing rogue free Claude accounts**

Free personal Claude accounts may be left behind by people who tried to sign in while SCIM and SSO emails from Microsoft Entra ID disagreed and nothing limited organization creation. For Enterprise plans and SCIM-provisioned Console organizations, removal of these rogue accounts goes through Claude's Support team. To keep it from recurring, so that a blocked person gets a clear error and no personal account, open the organization's Identity and access settings and turn on "Restrict organization creation".